Remote sessions run in the cloud in Anthropic-managed environments, and the Compliance API's remote session endpoints return their transcripts. Three groups count as remote: Cowork sessions started on claude.ai web or mobile, Claude Tag sessions started in Slack, and sessions in the new projects experience. Claude Tag sessions can also run on a self-hosted runner pool. A session in the new projects experience is remote no matter where it runs. These endpoints serve Claude Enterprise data only.